A finance analyst at a small travel agency tracks token consumption for the team's AI tools. One memory reorganization job shows zero tokens, and another that was stopped earlier shows a different total than it did a moment ago. He wonders whether his report is broken.

Both readings fit how the Claude API's beta Dreams feature reports usage. A dream is an asynchronous job that uses past sessions to produce a reorganized version of a memory store, and `BetaDreamUsage` holds the tokens it has used so far. The counts are zero while the dream is `pending` and update while it is `running`. They can also keep changing after a cancel.

The zero total is what a dream still in `pending` shows, and the shifting total can follow a cancel. He reads current counts with `GET /v1/dreams/{dream_id}`.